A developer building a quarterly permissions review gave a colleague a custom role in the company's Claude Enterprise organization. The review export still shows that colleague as `user`, and she suspects a sync bug.

Nothing is out of sync. On records from the Compliance API List organization users endpoint, `organization_role` is the person's built-in membership level within the listed organization. Its value is one of `admin`, `billing`, `claude_code_user`, `developer`, `managed`, `membership_admin`, `owner`, `primary_owner` or `user`.

Custom role-based access control (RBAC) role assignments are a separate axis, returned by the List roles endpoint, and `organization_role` is independent of them. Her review should treat the two as different columns: the built-in level from the user record, and the custom roles from List roles. Reading users requires `read:compliance_user_data`, and reading roles requires `read:compliance_org_data`.